A venture partner's associate has finished a forecast of a study's chances. The partner wants the number, a scientific adviser wants the sources, and a statistician wants the code. The associate needs to know which file goes to whom.

A run of the Clinical Trial Forecast skill, from Anthropic's anthropics/life-sciences repository, writes its results to `outputs/deliverables/`.

- `forecast_summary.json` holds the probability of success and its Monte Carlo error, meaning how much the number moves from simulation noise alone.
- `forecast_report.md` and `.html` hold the report, with numbered sources.
- `forecast_claim_ledger.md` lists each headline claim and its checker's verdict.
- `model/` holds the model's inputs, the code an agent wrote, its results and the critiques.

The partner gets the summary, the adviser gets the report and the ledger, and the statistician gets `model/`.